**Q: Which scope goes on the federation rule for MCP tunnels, and how do I get the rule's ID later?**

The scope is `workspace:manage_tunnels`. When you turn on **Set up programmatic access** while creating an MCP tunnel in the Claude Console (a research preview feature), a **Federation rule** picker appears. Select an existing rule with that scope, or click **Create federation rule** to make one inline. Don't look for the ID on the tunnel afterward, because the rule is org-level and isn't stored on the tunnel. Its ID, which starts with `fdrl_`, is on the **Rules** tab of the Workload identity page at `platform.claude.com/keys/workload-identity?tab=rules`. Your deployment needs that ID when it uses programmatic access.